**Training a mixed team with no training budget**

Carlos handles staff development at a nonprofit. Some colleagues have barely opened Claude, and two are developers who want to build with it. He has been stitching together his own slide deck of tips, has no money for courses, and wants people to have something showing that they finished.

Claude Academy, at academy.claude.com, meets all of these needs. It offers free guided courses that come with certificates of completion. The topics run from everyday Claude use to Cowork (handing Claude a goal on the desktop and returning to completed work), Claude Code (coding with Claude in the terminal and IDE), and the API. Carlos can send beginners to the everyday-use courses, point the developers to the Claude Code and API courses, and ask everyone for their certificates afterward.